Adaptive thinking is a form of thinking on the Claude API in which Claude determines its thinking allocation dynamically. As a result, the number of thinking tokens differs from one request to the next. Thinking tokens count toward the context window and are billed as output tokens, so under adaptive thinking the space and cost that thinking takes up also change between requests.